**Migration note: recounting prompts when moving to a newer Claude model**

A team moving a support assistant from `claude-opus-4-6` to `claude-opus-5-6` has a spreadsheet of prompt sizes measured on the older model. Those numbers should be retired. Claude 4.7 and later models, along with Claude Mythos Preview, use a newer tokenizer, and the same input text comes out to approximately 30 percent more tokens than it does on earlier models.

Multiplying every row by 1.3 is not a substitute for measuring, because the exact increase depends on the content and the shape of the workload. A prompt recorded at 10,000 tokens might land near 13,000, or above or below that figure. The recommended practice is to recount each prompt against the model that will serve it.

Token counting on the Claude API does this job: it determines how many tokens a message contains before the message is sent to Claude. With the Python SDK, the call names the target model:

```python
import anthropic

client = anthropic.Anthropic()

response = client.messages.count_tokens(
    model="claude-opus-5-6",
    system="You are a scientist",
    messages=[{"role": "user", "content": "Hello, Claude"}],
)

print(response.json())
```

For this small request the output is `{ "input_tokens": 14 }`. The team substitutes each real system prompt and message list, then records the new totals.

The fresh counts feed the decisions that the old ones supported: planning for rate limits and costs ahead of time, routing requests between models, and fitting prompts to a target length. Each recorded value is still an estimate. The number of input tokens actually used when the message is created might differ by a small amount, so a length target should leave a little room.